# Questions and answers: administrative endpoints in the Zoom Contact Center API

These answers follow the Contact Center reference of the partner-built Zoom plugin in `anthropics/knowledge-work-plugins`. The base URL is `https://api.zoom.us/v2`, and names in parentheses are operation IDs.

**How is a role copied?**
Send `POST /contact_center/roles/duplicate` (`Duplicatearole`). The path has no `{roleId}` segment.

**Can privileges be deleted through their own endpoint?**
Yes. `DELETE /contact_center/roles/{roleId}/privileges` (`Deleteroleprivileges`) deletes role privileges.

**Which call shows who holds a role, and which call grants it?**
Both use `/contact_center/roles/{roleId}/users`. A GET request lists the users of the role (`getRoleUsers`), and a POST request assigns the role (`assignRoleUsers`).

**How is a role unassigned?**
Add the user's ID to that path and use DELETE: `DELETE /contact_center/roles/{roleId}/users/{userId}` (`deleteRoleUser`).

**Where are consumer routing profiles managed?**
Listing uses GET and creation uses POST on `/contact_center/consumer_routing_profiles`. An individual profile lives at `/contact_center/consumer_routing_profiles/{consumerRoutingProfileId}`, where GET reads it, PATCH updates its details and DELETE removes it.

**Where are operation logs found?**
They are listed by `GET /contact_center/reports/operation_logs` (`listOperationLogs`). The operation is filed under the "Reports V2(CX Analytics)" tag, but a search under `/contact_center/analytics/` will miss it. It is the only endpoint in that tag whose path begins with `/contact_center/reports/`.

**Which scopes do these calls need?**
Scope names vary by operation and are frequently granular. The Zoom API Hub page for each operation gives the exact scopes and should be checked before implementation.